**Claude Code uses that fall outside Anthropic's BAA**

Starting a session from Claude Desktop does not guarantee coverage under Anthropic's Business Associate Agreement (BAA). The Code tab can be eligible, yet a session that runs in the cloud is uncovered whether Claude Desktop or Claude Code on the web launched it; these are Claude Code cloud sessions. On Claude Enterprise the uncovered group also includes the mobile surface, Claude Code in the Claude mobile app, plus the betas Claude Code Remote Control, Claude Code Computer Use, Claude Code Security and Claude Code Review.